Reading Claude rate limits from Python starts with a choice of scope: the whole organization, or the overrides set on one workspace. The first needs no argument, and the second needs the workspace ID. In both cases a `for` loop keeps pulling more pages as needed. With Admin API credentials, the Anthropic SDK methods of the Rate Limits API are `client.organization.rate_limits.list` and `client.organization.workspaces.rate_limits.list`.

```python
client = anthropic.Anthropic()

for entry in client.organization.rate_limits.list():
    print("org", entry.group.type)

for entry in client.organization.workspaces.rate_limits.list(
    "wrkspc_01JwQvzr7rXLA5AGx3HKfFUJ"
):
    print("workspace", entry.group.type)
```